# Troubleshooting session length in Claude Desktop gateway single sign-on

These entries apply when Claude Desktop signs users in to an LLM gateway through an OIDC identity provider. Silent refresh, where the app renews the token in the background, depends on the `offline_access` scope being in the authorization request.

## Users are asked to sign in again about every hour

**Likely cause:** `scopes` was set explicitly while `bearerTokenType` is `"id_token"`, which is the default. In that combination Claude Desktop doesn't add `offline_access`, so users must sign in each time the ID token expires, commonly after about one hour.

**Fix:** add `offline_access` to your `scopes` value. Alternatively, leave `scopes` unset, because the default, `openid profile email offline_access`, already has it.

## Sign-in fails with `invalid_scope`

**Likely cause:** the authorization server rejects `offline_access`. With `bearerTokenType: "access_token"`, Claude Desktop appends that scope to any `scopes` value you supply, even if you didn't list it.

**Fix:** set `appendOfflineAccess` to `false` and put your provider's own refresh-token scope in `scopes`. For Entra ID, Okta and Auth0, keep the automatic append on.

## Users stay signed in after `inferenceSessionLifetimeSec` runs out

**Cause:** this is expected. The key only times a re-authenticate banner, and Claude Desktop doesn't sign anyone out when its time elapses.

**Fix:** enforce the limit at the identity provider. Choose a limit that applies to refresh tokens and counts from the moment the user signs in. Then set `inferenceSessionLifetimeSec` to that same duration, expressed in seconds, so that users see the banner before they reach the provider's limit.